While taking inventory of credentials, a repository administrator for the Claude Agent SDK for Python looked for the password or token that uploads packages, and could not find one. None is needed. Publishing `claude-agent-sdk` to PyPI uses PyPI trusted publishing, in which the PyPI project trusts a named workflow, so the upload requires no secret.

Releasing does require two other secrets:

| Secret | Used for |
|---|---|
| `ANTHROPIC_API_KEY` | Changelog generation and e2e tests |
| `DEPLOY_KEY` | SSH key for direct pushes to `main` |

`ANTHROPIC_API_KEY` fits the release step that generates a changelog entry using Claude, and it also serves the end-to-end tests. `DEPLOY_KEY` covers the direct pushes to `main`. The administrator's list was complete with these two entries.